"Why is input usage so much higher when students type the same things?" asks the developer of a music theory practice app, a week after moving from Claude Haiku 4.5 to Claude Haiku 5.5. One-off questions rose moderately, while long lessons rose far more.

Two changes stack. Claude Haiku 5.5 uses the newer tokenizer shared with Claude 4.7 and later models, which counts identical text as approximately 30 percent more tokens, with the exact increase depending on the content. That affects every request. In addition, Claude Haiku 5.5 keeps thinking blocks from all earlier assistant turns in context and counts them as input tokens, whereas Claude Haiku 4.5 kept only the latest turn's. That explains the long lessons. The developer should recount prompts and revisit `max_tokens` values and cost estimates; thinking block clearing removes older blocks.